**Q: So once co-browsing starts in the Zoom plugin's form example, the customer has to wait for the agent to leave before it stops?**

No, the customer can stop it. The Form Completion Assistant quick start in the partner-built Zoom plugin (Anthropic's knowledge-work-plugins repository) puts an "End Assistance" button in the help widget that displays the session PIN. Clicking it checks that a session exists, calls `end()` on the stored Zoom Cobrowse SDK session, held in `sessionRef`, and hides the widget.

```javascript
document.getElementById("end-session").addEventListener("click", () => {
  if (sessionRef) {
    sessionRef.end();
    document.getElementById("help-widget").style.display = "none";
  }
});
```